**Hearing about every finished turn, or silencing a project**

You might want the Claude desktop app to alert you whenever a thread in a Claude Code project finishes a turn, which isn't among the default alerts. Or you might want one project to stop notifying you altogether. Both changes are made in the same place: open the project's sidebar menu and choose **Notifications**. Threads here are the parallel sessions that Claude starts for the tasks you send to the project conversation. Projects are available in public beta on Pro, Max, Ultra, Team, and Enterprise plans.